**How many places does an organization's `uuid` show up under another name?**

*Mapping fields across Compliance API responses and I keep losing track.*

Start from the `uuid` that List organizations (`GET /v1/compliance/organizations`) returns. It is the canonical identifier for downstream lookups, and the identical bare value turns up in three other places:

- as `{org_uuid}` in the path of per-organization endpoints, such as `/v1/compliance/organizations/{org_uuid}/users`;
- as `organization_uuid` on Activity Feed, chat, project, and session records, where you can join it to `uuid` directly;
- as `organization_id` in the Effective organization settings response.

Be careful with that last name. On Activity Feed, chat, and project records, `organization_id` is `org_`-prefixed, so it names the same organization in a different form. On those records, join on `organization_uuid`.